During a cleanup, an infrastructure team at an online retailer disabled an encryption key that looked unused. Since then, their transcript sync job has failed on page after page, and waiting overnight changed nothing.

The retailer uses customer-managed encryption keys, and the job calls the Claude Compliance API's messages endpoint for local sessions, those run on users' machines:

```text
GET /v1/compliance/apps/sessions/local/{session_id}/messages
```

For such organizations, this endpoint returns the 503 "Captured content is temporarily unavailable. Try again shortly." on every page that holds content the key cannot decrypt. A disabled, revoked or destroyed key triggers it, and so does a key that cannot be reached. Despite the word "temporarily", the error lasts as long as the key stays unusable, so backoff alone will not clear it. The team needs to look at the key in its key management service.